The Makefile of Anthropic's archived riv2025-long-horizon-coding-agent-demo repository held defaults specific to the original deployment, as LEARNINGS.md documented (with real values replaced by placeholders):

```makefile
AGENT_RUNTIME_ID ?= <ORIGINAL_RUNTIME_ID>
EXECUTION_ROLE_ARN ?= arn:aws:iam::<ORIGINAL_ACCOUNT_ID>:role/claude-code-agentcore-role
VPC_ID ?= <ORIGINAL_VPC_ID>
GITHUB_REPO ?= <ORIGINAL_OWNER>/<ORIGINAL_REPO>
```

The `?=` operator assigns a value only when the variable is not already defined. A new deployer who forgot to override these four variables therefore silently received the original deployment's values, which were wrong for the new account.